**Starting a C# service on `claude-opus-5-6` against the Claude API. Anything I should set up front for declined requests?**

Turn on server-side refusal fallback, a beta feature that lets another model serve a declined request. In the Anthropic C# SDK, make the call through `client.Beta.Messages` and put both properties on its `MessageCreateParams` from `Anthropic.Models.Beta.Messages`:

```csharp
Fallbacks = new Default(),
Betas = ["server-side-fallback-2026-07-01"],
```

`new Default()` is the C# spelling of the API's `"default"` form. Including it is the recommended default for code that uses `claude-fable-5-2`, `claude-fable-5-1`, `claude-opus-5-6`, `claude-opus-5-5`, `claude-opus-5`, `claude-sonnet-5-6` or `claude-sonnet-5-5`. The feature is documented only for the Claude API and Claude Models on Google Cloud (Anthropic managed).